**How to install and manage a plugin in the Claude Code VS Code extension**

Plugins bring skills, hooks, and MCP servers into Claude Code, where MCP stands for Model Context Protocol and an MCP server gives Claude access to external tools, databases, and APIs. In the VS Code extension you handle plugins from one dialog.

1. Open the chat panel. With a file open, click the Claude icon at the top right of the editor. With or without a file open, you can click **Claude Code** in the Status Bar.
2. Find the prompt box at the bottom of the chat panel and type the command that opens the plugins dialog:

   ```text
   /plugins
   ```

3. Locate the row of the plugin you want and click **Install** on that row.
4. Select a scope for the plugin.

The dialog is not limited to installation. Return to it with `/plugins` when you need to configure a plugin or uninstall one. Marketplaces are managed from the same plugins dialog.

Keep this command separate from `/mcp`, which opens a different dialog. The `/mcp` dialog is where you add an MCP server by entering a name, a transport, and a command or URL. It asks you to select a scope too, but installing a plugin is done from the plugin's row in the `/plugins` dialog.